A small studio makes an interactive mystery game whose scenes are written on the fly through the Messages API on the Claude API. Players stare at half-finished paragraphs, and the developers are choosing a model that can write faster.

Fast mode, enabled with `speed: "fast"`, raises output tokens per second by up to 2.5x at premium pricing, with no change to intelligence. For the Messages API on the Claude API, three models have it with the status Available: Claude Fable 5.2, Claude Mythos 5.2 and Claude Opus 5.5. A fourth, Claude Opus 5, has it in research preview, which means asking an account manager for access. The studio picks Claude Fable 5.2 and calls it from Python:

```python
client = anthropic.Anthropic()

response = client.messages.create(
    model="claude-fable-5-2",
    max_tokens=4096,
    speed="fast",
    messages=[{"role": "user", "content": "Write the scene in the locked library"}],
)
```